A crossword-hint app's developer wrote careful looping code for downloading Claude token counts, then assumed spending figures would need a separate downloader with its own stopping rule. One routine can serve both. The legacy Usage and Cost API, supported for Claude Console organizations, splits large results into pages identically on `/v1/organizations/usage_report/messages` (tokens) and `/v1/organizations/cost_report` (costs).

Each response carries two fields. `has_more` says whether another page exists, and `next_page` holds the token that fetches it. The routine sends the first request, and while `has_more` is `true` it requests again with the most recent `next_page` value in the `page` query parameter. It stops when `has_more` is `false`. Both endpoints require Admin API credentials, such as a Console Admin API key; keys scoped to a single workspace don't work. For new integrations, the recommended choice is the Usage and Cost Analytics API, which is in beta.